# Test plan: verifying agent update behavior in Claude Managed Agents

**Purpose.** Confirm that a Python deployment tool matches the update rules of Claude Managed Agents (beta, header `managed-agents-2026-04-01`) on the Claude API. Amazon Bedrock differs in places and is out of scope.

**Fixture.** Before each case, create a fresh agent that has a system prompt, a description and this `model` object. It assumes a workspace that allows the `"us"` geo.

```json
{"id": "claude-opus-5-6", "effort": "high", "inference_geo": "us"}
```

| Case | Update sent | Expected result |
| --- | --- | --- |
| A | `model={"id": "claude-opus-5-6"}` | The `inference_geo` pin is cleared, because a supplied `model` replaces the stored object. Effort stays high, because the `id` is unchanged. |
| B | `model` with a different `id` and no `effort` | Effort resets to the new model's default, and the pin is cleared. |
| C | `model={"id": "claude-opus-5-6", "inference_geo": "global"}` | The pin becomes `"global"`, provided the workspace allows it. |
| D | `system=None` | The system prompt is cleared. `description=None` works likewise. |
| E | A new `name` | The name is overwritten. `name` and `model` are mandatory and can't be cleared. |

Cases A and B document that `effort` is the single `model` field able to survive omission.

**Concurrency case.** Two callers send updates like the following with different descriptions and no `version`:

```python
client.beta.agents.update(
    agent.id,
    description="Writes and reviews code.",
)
```

Without `version`, each update applies regardless of the agent's current version. The later value is kept and neither caller is told of the overwrite, and the same holds for a shared `metadata` key. This mode is intended for a declarative apply loop that owns the agent, such as a CI job syncing checked-in definitions.